**Decision guide: standard or executive announcement for a Claude Code rollout**

The Claude Code communications kit in the Claude Help Center puts launch messages in Part 1, ahead of a twenty-message Slack/Teams tips campaign (Part 2) and an FAQ with a link directory (Part 3). Part 1 offers a primary announcement in email and Slack formats, plus optional variants for an executive sponsor and for pilot groups. The table compares the primary message with the executive variant.

| | Standard announcement | Executive-sponsor variant |
| --- | --- | --- |
| Role | The org-wide rollout message | A request under an executive's name |
| Content | What Claude Code is, a two-minute start, one concrete task, and where code goes | One ask: ten minutes to install it and run one real task |
| Deliberately omitted | — | Feature tour and FAQ |

**Use the standard announcement** when readers need the explanation. It introduces the AI coding agent, gives setup steps, offers a task, and answers "where does my code go?" in advance.

**Use the executive variant** when a CTO, CIO or SVP Engineering has agreed to sponsor the launch. It should go out under that person's name and from that person's account. Compared with the same message from an admin or tooling team, executive sends consistently get higher open rates and faster first-week activation, and they signal a company priority rather than an optional experiment. A sponsor can also co-sign the launch announcement.

The two messages divide the work. The executive's job is to make the ask land that day, while the standard announcement and the `#claude-code` questions channel cover how to do it.